Access Transparency works through the Compliance API and records when Anthropic personnel access your data. Its scope is limited to what Access Transparency covers. One exclusion matters for Enterprise Frontier Safeguards (EFS, in beta): on Claude Platform, Access Transparency has no record for data in customer-owned storage, which is Sealed Safety Data (encrypted prompts, responses, and model reasoning) kept in a bucket in your own cloud account.